**Two settings, two jobs**

A reviewer on a course-authoring tool assumes that the host list on a stored key works as a firewall, opening listed sites to the agent and blocking the rest.

In Claude Managed Agents (beta, header `managed-agents-2026-04-01`) it does neither. The key is an `environment_variable` vault credential, a sandbox placeholder replaced with the real secret on outbound requests (not yet supported with self-hosted sandboxes). On that credential, `allowed_hosts` in `networking` decides which requests use the secret. It doesn't decide which requests are allowed. Whether the agent can reach a domain at all is set at the environment level.

A secret-substituted request succeeds only if both levels include the domain, each through `unrestricted` networking or by naming it in `allowed_hosts`. For the tool's Notion calls, `api.notion.com` has to be covered on the credential and in the environment.